**Q: My plan is to keep requesting the same batch in a loop until it finishes. Am I right that the Claude API's beta Message Batches API supports that?**

You are right. A Message Batch is a batch of Message creation requests, and the endpoint that retrieves one is idempotent, meaning that repeating the request has the same effect as making it once. It can be used to poll for batch completion:

```
GET /v1/messages/batches/{message_batch_id}
```

Replace `{message_batch_id}` with the ID of the batch that you want to check. Getting the output is a separate step. The retrieve response includes a `results_url` field, and you make a request to that URL to access the results of the Message Batch.